Every Monday a BI engineer at a university goes through the jobs that keep Tableau's data extracts up to date, removing ones that are no longer needed and adjusting others. He asks whether the Tableau plugin for Claude has tools for this part of his work.

It has three. The plugin, made by Tableau and listed in the Claude marketplace, includes these tools for extract refresh tasks:

```
list-extract-refresh-tasks
delete-extract-refresh-task
update-cloud-extract-refresh-task
```

The first verb in each name marks its role: one lists the tasks, one deletes a task and one updates a task. The update tool is the only one of the three with "cloud" in its name, so the engineer writes it down exactly as `update-cloud-extract-refresh-task` when he lists the plugin's tools for his team.